`ListConnectors`, the connector registry check, is treated with caution by the prospect-intake skill in Anthropic's Claude for Financial Advisors plugin. According to the skill, it can answer "No installed connectors found" even in a session with several live, working connectors, and in some clients it renders a user-facing card instead of returning data. The skill concludes that `ListConnectors` can explain a gap but never establish one, and that an empty result means "unknown", never "nothing is connected".